**The integration status report is basically a project update, so I figured I could forward it to anyone on the deal's business side. Any problem with that?**

There can be. The status report produced by the integration-management skill (corporate-legal plugin, Anthropic's claude-for-legal repository) begins with a work-product header, which differs by role according to the plugin config, followed by a warning. The warning explains that the report is derived from the purchase agreement, diligence findings and post-closing integration records, and so takes on the privilege and confidentiality status of those materials.

In its own words, "distribution beyond the privilege circle can waive privilege. Confirm the recipient list before sending." Check who is receiving the report before you pass it along.